**Letting Claude Code handle Cloud KMS key setup**

An administrator who would like help connecting a Google Cloud KMS key to Claude can hand the job to Claude Code by entering:

```text
/claude-api help me configure a customer-managed encryption key with Google Cloud KMS
```

The job in question is to make the key in Cloud KMS, let Anthropic access it, and start using it in Claude Enterprise, Claude Platform, or Claude Models on Google Cloud (Anthropic managed). The feature being configured is called customer-managed encryption keys, abbreviated CMEK.